Someone getting ready for a meeting may want to look up a contact, company or deal, review the real notes and interaction history behind it, and later change the record when the deal moves forward. Searching, meeting prep and record updates of this kind are the uses named in the Claude marketplace listing for the Affinity plugin.